Administrators reviewing a remote machine may ask for whom Claude Code is signed in there. The answer is the person using Claude Desktop, and Desktop performs that sign-in on the remote machine. Organizations that run Desktop on a third-party provider are excluded from this behavior. It applies to sessions in which Desktop connects to another machine and runs Claude Code on it, known as SSH sessions.